**Q: Where do I see what Claude changed in a Claude Code cloud session? All I have on screen is the chat.**

Look for the **Changes** card in the panel beside the chat. After Claude pushes its changes to a branch, the card shows how many lines were added and removed, such as `+42 -18`. Clicking those line counts opens the diff view.

Since you only see the chat, the panel is probably hidden. Click **Activity panel** or **Show session rail** in the session's title bar. If neither button appears, open the title bar's **⋯** menu, select **View options** or **More > View options**, and then select **Show session rail**.